`BUILD_RPATH` and `INSTALL_RPATH` are the two CMake target properties that set RPATH, a library search path attached to the built program, for a Zoom Video SDK project on Linux. The Qt5 dependencies guide in the Zoom plugin of Anthropic's knowledge-work-plugins repository assigns them in `CMakeLists.txt` through `set_target_properties`, giving both the same value, the SDK library directory.

```cmake
set_target_properties(${PROJECT_NAME} PROPERTIES
    BUILD_RPATH "${CMAKE_SOURCE_DIR}/lib/zoom_video_sdk"
    INSTALL_RPATH "${CMAKE_SOURCE_DIR}/lib/zoom_video_sdk"
)
```